The deployment tool can decide which certificate option a Claude Enterprise MCP tunnel uses. A team planning to roll out the tunnel stack with Kustomize or with `kubectl apply` can't use a setup token, and supplying only its own certificate authority (CA) doesn't meet the requirement either. The team has to issue the proxy's certificate itself, which means choosing your own server certificate.